**Can manage** and **Can view** are the two settings in the **Security posture** row of a custom role's **Admin permissions** tab in claude.ai. With **Can manage**, a member can see the Security posture page, attest on it, and clear attestations, but cannot turn the page off and on. **Can view** is narrower: the member sees the page and cannot attest, clear an attestation, or turn the page off and on.